`claude mcp add` registers an MCP server with Claude Code, and its scope decides whether cloud sessions can see the server. At the default local scope or the user scope, the command writes to `~/.claude.json` on your machine, so the server isn't available in Claude Code cloud sessions. Run `claude mcp add --scope project` from the repository root to write the repo's `.mcp.json` instead, then commit that file. Loading it still requires a session that started with one repository and none added since, and Claude Tag sessions, cloud threads in a project, PR Steward sessions and Approvals classifier runs are exceptions.